Two open calls sit in the history of a school-timetable app's coding agent: the slow test run, and Claude's later request to pause. Test output has just arrived, and the developer is unsure which call should receive it.

Under async tools on the Claude Messages API, each call gets its own `tool_result` block, matched by its own `tool_use_id`. The pause is a call to the `wait` tool, which Claude makes when it has nothing else to do or say until a result arrives. The documented example with `claude-opus-5-6` splits the content this way:

| Call | ID | Result content |
| --- | --- | --- |
| `wait` | `toolu_02` | "A result arrived." |
| `run_tests` | `toolu_01` | "227 passed, 1 failed: test_login" |

The outcome belongs to `run_tests`, which was answered earlier with `status: "running"`. That call stays running until a block without the status is in `messages`, and answering `wait` alone doesn't supply one.